The end-to-end evaluation in the Claude Cookbook guide "Retrieval augmented generation" (published July 2, 2024) tests a complete retrieval augmented generation (RAG) system on 100 questions. RAG means that Claude answers with the help of documents retrieved from a knowledge base. For every question, the system produces a Generated Answer, and a judge model compares it with a reference called the Correct Answer. In the recorded run, Claude 3 Haiku handled generation and Claude 3.5 Sonnet served as the judge, so absolute values will differ on a re-run with current models.